**A check before upgrading runners on Kubernetes**

Months ago, Lena's team mounted a Kubernetes ConfigMap under `~/.claude` on their Linux runner pods, then wrote a startup script that copies its files into each session. Now she is scheduling a version upgrade.

She operates a Claude Code self-hosted environment (public beta on Team and Enterprise plans), where a runner process executes cloud sessions on her own infrastructure. Before updating to Claude Code v2.1.339 or later, she should review every ConfigMap or Secret mounted at or below the runner's host config directory, `~/.claude` by default. After the update, sessions use the settings, rules, hooks and `env` in that volume, including stale entries.

Her script needs attention too. A wrapper script or hook that copies or links files from the volume into a session's `CLAUDE_CONFIG_DIR`, the session's config directory, should add only the files missing there.